The Message Batches API works with Messages API requests: a batch is a collection of such requests that Claude processes asynchronously and independently of one another. Managed Agents is outside its scope, and batch processing is listed as not available there. A developer planning to use batching therefore needs work that is expressed as Messages requests.